Prompt engineering is critical in a system where one LLM chooses the subtasks for others, because the chosen breakdown may be less than optimal. Workers carry out the subtask types and descriptions they are given, so the quality of the split matters to the results. The Claude Cookbook flags this suboptimal decomposition by the planning model, known as the orchestrator, as a failure mode to consider in its December 19, 2024 recipe on the orchestrator-workers pattern.